The error text "`budget.max_list_cost` must be greater than the session's consumed list cost" means that a `sessions.update` call on a Claude Managed Agents session (beta) asked for a spend cap no higher than what the session had already spent. It arrives as an `invalid_request_error` with status 400, and the remedy is an amount, in cents, above `usage.list_cost`. Python code catches it as `anthropic.BadRequestError`:

```python
BETAS = ["managed-agents-2026-04-01"]
too_low = {"type": "limit", "max_list_cost": {"currency": "USD", "amount": "1"}}
try:
    client.beta.sessions.update(session.id, budget=too_low, betas=BETAS)
except anthropic.BadRequestError as err:
    print(err.message)
```